# How to set up a Slack channel for Claude Tag with the Claude API

An organization can prepare a Slack channel for Claude Tag by calling Set Up Slack Channel, a beta organization endpoint of the Claude API. The call sets the channel up and returns it with its identifier.

**1. Collect two Slack identifiers.** The channel's identifier starts with `C` or `G`, and the identifier of the workspace that contains it starts with `T`. Each is a string of 2 to 32 characters. Your organization must own the workspace.

**2. Make sure the channel can pass Slack's confirmation.** Before setup, Claude's Slack app asks Slack to confirm three things: the channel is in the workspace you named, it is not archived, and the app can see it. A channel that fails the confirmation returns 404.

**3. Send the request.** Use this method and path:

```
POST /v1/organizations/claude_tag/slack_channels
```

Both identifiers go inside a `slack` object in the body:

```json
{
  "slack": {
    "channel_id": "C0456EFGH",
    "workspace_id": "T0123ABCD"
  }
}
```

The endpoint accepts two headers, `anthropic-version` and `anthropic-beta`, and both are optional.

**4. Repeat the call when you are unsure of the outcome.** A channel may already be set up because someone did it in claude.ai, because Claude's first use in the channel did it, or because an earlier request succeeded. In all three cases the endpoint returns the existing channel. A script that lost a response can therefore send the same request again, and it does not need to check first whether the channel was set up.